**Can I get Claude usage summaries for just two of our teams instead of the whole organization?**

You can if those teams are RBAC groups. The Claude API's Get Activity Summaries endpoint (Claude Enterprise plan, `read:analytics` key scope) takes a `filter[]` parameter written as `dimension:value`, and `rbac_group_id` is the only dimension it supports. Repeating the parameter combines groups with OR, up to 100 entries:

```
GET /v1/organizations/analytics/summaries?starting_date=2026-01-15&filter[]=rbac_group_id:{id}&filter[]=rbac_group_id:{id}
```

Replace each `{id}` with a different group's identifier. Two forms are accepted: the tagged id beginning `rbac_group_`, which appears in responses and in the spend-limits API, or the group's bare UUID. Seat, invite and adoption-rate fields are null on filtered rows.